`page.getTextContent()` is the pdfjs-dist call that the pdf skill's REFERENCE.md, in Anthropic's anthropics/skills repository, uses to get text out of a PDF page. pdfjs-dist is the package for PDF.js, Mozilla's JavaScript library for rendering PDFs in the browser. The example loads the file with `pdfjsLib.getDocument('document.pdf')`, awaits `.promise`, and fetches pages 1 through `pdf.numPages` with `pdf.getPage(i)`. Each item's `item.str` is then joined with spaces.

```javascript
import * as pdfjsLib from 'pdfjs-dist';

async function extractText() {
    const loadingTask = pdfjsLib.getDocument('document.pdf');
    const pdf = await loadingTask.promise;

    for (let i = 1; i <= pdf.numPages; i++) {
        const page = await pdf.getPage(i);
        const textContent = await page.getTextContent();
        const pageText = textContent.items
            .map(item => item.str)
            .join(' ');
    }
}
```